**Q: If my srt config on Windows names a path through a junction, or in different letter case, it still counts as being inside the denied folder, correct?**

Correct for local paths. When Anthropic Sandbox Runtime (srt) ranks filesystem rules on Windows (alpha), for example to decide that an `allowWrite` at or beneath a `denyWrite` path grants `READ|EXECUTE` only, it judges "beneath" on the paths as they resolve on disk. Links, junctions, 8.3 names and letter case make no difference to the outcome. UNC paths, such as those starting with `\\server\share`, are handled differently: srt compares a UNC path as it is spelled, whatever its case.